`CrashLoopBackOff` on a new pod in a Helm rollout of a Claude Enterprise MCP tunnel is diagnosed from the previous logs of two containers, the tunnel client and the proxy:

```bash
kubectl -n mcp-tunnel logs <pod> -c tunnel-client --previous
kubectl -n mcp-tunnel logs <pod> -c mcp-proxy --previous
```

The error names a value. Correct that value and apply the change promptly, because the old pods serve only until they restart.